Staff at a catering company ask a Ruby assistant things like how many chairs seven rows of fifteen need. The developer has the arithmetic code but no wish to build the back-and-forth that runs it whenever Claude asks.

The tool runner in the Anthropic Ruby SDK handles that tool execution loop automatically. A tool is code that Claude can call, and the runner is reached through the beta namespace, as `anthropic.beta.messages.tool_runner`. Pass tool instances in `tools`, and chain `.each_message` to see every message.

```ruby
anthropic = Anthropic::Client.new

class CalculatorInput < Anthropic::BaseModel
  required :lhs, Float
  required :rhs, Float
  required :operator, Anthropic::InputSchema::EnumOf[:+, :*]
end

class Calculator < Anthropic::BaseTool
  input_schema CalculatorInput

  def call(expr)
    expr.operator == :+ ? expr.lhs + expr.rhs : expr.lhs * expr.rhs
  end
end

anthropic.beta.messages.tool_runner(
  model: Anthropic::Model::CLAUDE_OPUS_5_6,
  max_tokens: 1024,
  messages: [{role: "user", content: "What's 15 * 7?"}],
  tools: [Calculator.new]
).each_message { |message| puts message.content }
```